A hand-written loop in a flight-rebooking agent trims old fare-lookup results before each call to Claude. It has three hard-coded numbers: a size at which trimming begins, a count of lookups to hold on to, and a minimum amount to remove. The C# developer would like to retire it.

Context editing, a beta feature of the Claude API, covers this with `BetaClearToolUses20250919Edit`. The edit accepts three settings, all optional: `Trigger`, `Keep` and `ClearAtLeast`. As the type names show, the first and last are expressed in input tokens and `Keep` in tool uses. The edit goes in the `Edits` list of a `BetaContextManagementConfig`, assigned to `ContextManagement`:

```csharp
Betas = ["context-management-2025-06-27"],
ContextManagement = new BetaContextManagementConfig
{
    Edits = [new BetaClearToolUses20250919Edit
    {
        Trigger = new BetaInputTokensTrigger(30000),
        Keep = new BetaToolUsesKeep(3),
        ClearAtLeast = new BetaInputTokensClearAtLeast(5000)
    }]
},
```

These fields belong on a request sent through `client.Beta.Messages.*`.